**Q: Avanquest PDF plugin for Claude Desktop: which formats can a PDF be turned into?**

Five: Word, PowerPoint, Excel, text and JSON. The Avanquest PDF API Extension, an MCP (Model Context Protocol) server that gives Claude Desktop PDF tools through the Avanquest PDF API, has one tool for each:

- `pdf_convert_to_word` for Word
- `pdf_convert_to_powerpoint` for PowerPoint
- `pdf_convert_to_excel` for Excel
- `pdf_to_text` for text
- `pdf_to_json` for JSON

The names follow two patterns. The Word, PowerPoint and Excel tools begin with `pdf_convert_to_`, while the text and JSON tools use the shorter `pdf_to_` prefix.